A research assistant's short summarization prompt for Claude works well on brief memos. Then he receives a filing that runs beyond typical token limits, and his workaround is to paste only the opening pages and hope the rest matters less.

Long documents call for their own treatment. The Claude Cookbook guide "Summarization with Claude" (August 2024) lists, among its best practices, implementing effective, advanced strategies for long documents, and handling text beyond typical token limits is one of its main topics. It suggests experimenting with different chunking strategies, meaning different ways of splitting a long document into pieces. It also presents Summary Indexed Documents, an advanced RAG approach. The assistant should stop discarding pages, split the filing into chunks, try more than one way of splitting it, and evaluate the resulting summaries to see which strategy serves his documents best.